**Sorbet caveats when editing anthropic-sdk-ruby**

Sorbet should mostly work out of the box when editing the Anthropic SDK for Ruby directly, according to the CONTRIBUTING.md of anthropics/anthropic-sdk-ruby. There are two caveats, both due to `*.rb` and `*.rbi` files being colocated in the same project. Go to definition might confuse Sorbet, so it may not always navigate to the correct location. Also, a spurious "Duplicate type member" error is present for each generic type in `*.rbi` files. These issues should not otherwise manifest when the library is used as a dependency.